# Pre-launch checklist for a recurring Managed Agents job

Before leaving an agent to run unattended, review these settings on its scheduled deployment. Scheduled deployments start sessions on a cron schedule and are in beta on the Claude API, Claude Platform on AWS and Claude Models on Google Cloud (Anthropic managed).

**Schedule**
- The `expression` has the five POSIX cron fields, `minute hour day-of-month month day-of-week`, and has been validated in the Claude Console, which can also generate one.
- The `timezone` is an IANA identifier, for example `"America/Los_Angeles"`.

**Async tools**
- Someone has decided whether the job needs them, knowing they can add runtime and token costs to each run.
- `async_tools` is `{"type": "enabled"}` or `{"type": "disabled"}`. It is never sent as `null`, which gets a 400 error.
- The agent's models support async tools. The API checks at the moment of enabling and again if the agent is changed while they are on, rejecting the request with a 400 error when a model lacks support.
- The team knows that each session copies the value at start, so a later toggle counts from the next run.

**Budget**
- The figure was chosen per run. The deployment places the same cap on every session it starts, with no cumulative ceiling.
- The amount is a string in cents: `"2000"` is about $20 USD per run.

A budget can be passed at creation or added afterward. In the Python SDK, with `client` as the Anthropic client:

```python
updated_deployment = client.beta.deployments.update(
    deployment.id,
    budget={
        "type": "limit",
        "max_list_cost": {"amount": "2000", "currency": "USD"},
    },
)
```

Finish by reading `updated_deployment.budget.max_list_cost.amount` and confirming that it shows `2000`.